A client that talks to the Files API over plain HTTP, with no Anthropic SDK, can still list the files of a single Claude Managed Agents (beta) session. The request needs the session ID in its query string and a beta header alongside it:

```
?scope_id=<session_id>
anthropic-beta: managed-agents-2026-04-01
```

From a shell, the same two values are supplied as flags to the `ant` CLI, whose command for this is `ant beta:files list --scope-id <session_id> --beta managed-agents-2026-04-01`.